**Getting current information to a gardening advisor on Bedrock**

A garden-center chain runs its plant-care agent on Amazon Bedrock and wants it to look up seasonal pest news online. The developer included the built-in toolset `agent_toolset_20260401`, yet the agent has no way to search.

That is expected on this platform. Claude Managed Agents is available in beta on Amazon Bedrock, but two of its built-in tools are not available there: `web_search`, which searches the web for information, and `web_fetch`, which fetches content from a URL.

For searching, there is an AWS route: an agent can use AWS's Web Search Tool through Amazon Bedrock AgentCore Gateway. That is the tool to give the gardening agent for its pest lookups. It is the alternative for web search specifically, and the built-in `web_fetch` tool stays unavailable on Bedrock.